**A new hire can't sign in the way a teammate did**

On her first day, Beatriz tried to set up Claude Desktop for third-party use by pasting in a Claude API key, as a teammate had done months earlier. It wasn't accepted, while the teammate's setup kept running.

Her company restricts sign-in through Claude Code's managed settings, with keys such as `forceLoginMethod`. For third-party deployments, Claude Desktop v6.6395.0 (2026-11-17) changed first-time sign-in where such settings restrict it. Someone with no third-party setup yet can't use a Claude API key. That person also can't use Claude Console sign-in if the settings require another method.

Setups already in use keep working, which explains the teammate's case, and other providers keep working too. Beatriz should ask her administrator which method the managed settings require, or which provider the company uses, and sign in that way.